A team building a real-estate listing writer reaches the deployment settings in the new Foundry portal and has to decide where inference may run. They would like it to stay in the United States. Claude in Microsoft Foundry handles this through the **Region scope** setting of a deployment, the model instance that the app calls.

Two values exist. **Global** is one. **Data Zone** is the other: it creates a US Data Zone Standard deployment, which keeps inference within the United States. Data Zone carries a condition, since it is offered only when the deployment is hosted on Azure. A deployment hosted on Anthropic uses Global.

So the team opens **Deploy**, then **Custom settings**, picks a **Model version** labeled for Azure hosting, and sets Region scope to **Data Zone**. Claude Opus 5.6 cannot be deployed this way, because Foundry offers it hosted on Anthropic only.